Decoding a sign-in token explained the puzzle for a developer at a veterinary-supplies wholesaler. Staff belonged to the right teams, yet no team matched a role on the self-hosted Claude Managed Agents server behind the reorder assistant. The identity provider had placed team names under `profile`, inside a field called `teams`.

By default, an `auth.issuers` entry reads the caller's groups from the `groups` claim and the caller's identity from the `sub` claim. The `groups_claim` and `subject_claim` fields name other claims. When the name starts with `/`, the server treats it as a JSON Pointer, a path into nested claims:

```yaml
    groups_claim: /profile/teams
```

The wholesaler's tokens identify people through `sub`, so `subject_claim` stays unset. A provider that nested the ID as well could use a value such as `subject_claim: /profile/id`.